**Owner reference patch after a `cma-sandboxes` recovery reinstall on GKE**

The owner reference patch points the objects that existing sandboxes own at `agents.x-k8s.io/v1beta1`. It is still required after the recovery reinstall of `cma-sandboxes`, the Helm chart for Claude Managed Agents self-hosted sandboxes, which is run when GKE removed `v1alpha1` before the release had moved:

```sh
for object in $(kubectl -n cma get pvc,secrets,pods,services -o jsonpath='{range .items[?(@.metadata.ownerReferences[0].apiVersion=="agents.x-k8s.io/v1alpha1")]}{.kind}/{.metadata.name} {end}'); do
  kubectl -n cma patch "$object" --type=json -p '[{"op":"replace","path":"/metadata/ownerReferences/0/apiVersion","value":"agents.x-k8s.io/v1beta1"}]'
done
```

The patch does not clean up a volume whose sandbox was deleted earlier. Such a volume remains until you delete it, and comparing `kubectl -n cma get pvc` with `kubectl -n cma get sandboxes` reveals it.